# Troubleshooting: file activity missing from a compliance query

These entries apply to the Compliance API endpoint `GET /v1/compliance/activities` when it is filtered with `activity_types[]`.

**A download does not appear under `claude_file_exported`.** That type covers a file exported from Claude to an external storage destination, and a person using a Claude app to download a file from the sandbox of a chat, either their own chat or one shared with them. A file downloaded by its file ID is recorded as `claude_file_viewed` instead, so add that type to the filter.

**A member downloaded five sandbox files, but only one export is listed.** This is expected, because downloading several files at once counts as one `claude_file_exported` activity.

**A file that came from a connector has no upload record.** Look under `claude_file_imported`, which means that Claude downloaded a file, or part of one, from a connector. `claude_file_uploaded` means that a file was uploaded, and `claude_file_deleted` means that one was deleted.

**Few files show `claude_file_text_extracted`.** The type describes text being extracted from a file that a user added when that file had a Microsoft Purview sensitivity label.

**A user reports being blocked from a file.** A denial in Claude.ai is `claude_file_access_failed`.

**File types reveal nothing about Google Drive or GitHub being turned on or off.** Integration changes have their own types. For Google Drive they are `claude_gdrive_integration_created` (enabled for the organization), `claude_gdrive_integration_deleted` (disabled) and `claude_gdrive_integration_updated` (configuration changed). GitHub follows the same pattern with `claude_github_integration_created`, `claude_github_integration_deleted` and `claude_github_integration_updated`.